**A rerun adds nothing twice, but read the reply**

A script that pushes cost codes onto a tag key's list for claude.ai projects stopped halfway and was started again from the top. Codes added in the first run are simply returned as they were, so no harm results. One field in each reply deserves a look: `archived_at` is `null` normally and holds a timestamp for an archived value. The beta Admin API for Claude Enterprise project tags calls this reply a `project_tag_value`, and its other fields include `project_tag_key_id`, `value` and `created_at`.